**Q: I use VoiceOver, and terminal apps with boxes and spinners are a mess to listen to. What does Claude Code actually print if I switch on its screen reader mode?**

It prints flat text. Screen reader mode is an opt-in mode of Claude Code, started for one session with `claude --ax-screen-reader`, that replaces the visual terminal interface with linear output. The interface chrome uses no box-drawing characters, and nothing is signaled by color alone. Content that hasn't changed isn't redrawn, and progress spinners appear as static text rather than animation. VoiceOver, NVDA and similar screen readers read the resulting lines in order. The mode doesn't turn on automatically when a screen reader is running, so you have to enable it yourself.